**Middle clauses of the word-limit prompt**

Anthropic's sample word-limit text for Claude Opus 5.6, a system prompt addition for strict limits only, first tells the model to aim for about 70% of a maximum. Two later sentences set exceptions and scope:

```text
When you edit the user's own text or write a piece for a form or application, stay just under the limit instead. A limit given with one request covers only that reply, and one set for the whole conversation holds for later replies until the user asks for something longer.
```

Edits and form pieces therefore run close to the cap.